# Onboarding conversation: a Ruby developer joins an MCP wrapping project

**Dana:** I understand we wrap our internal MCP server as custom tools for a Claude Managed Agents agent. It's a beta feature with a self-hosted sandbox. I write Ruby. What do I install?

**Lee:** An MCP SDK alongside the Anthropic SDK. For you that's `bundle add mcp faraday event_stream_parser`. PHP uses `composer require mcp/sdk`, Java `com.anthropic:anthropic-java-mcp`, and C# `dotnet add package ModelContextProtocol`. Rust takes `cargo add rmcp --features client,transport-streamable-http-client-reqwest`, Go `go get github.com/modelcontextprotocol/go-sdk`, and TypeScript `npm install @modelcontextprotocol/sdk`.

**Dana:** Our server wants credentials.

**Lee:** Those go on an option you give the MCP transport. Ruby and PHP call it `headers`. Elsewhere it's `.customizeRequest()` in Java, `AdditionalHeaders` in C#, `.custom_headers()` in Rust, `HTTPClient` in Go, `requestInit` in TypeScript, and `http_client` in Python.

**Dana:** Can I run the prebuilt worker from Ruby?

**Lee:** No. Serving uses `EnvironmentWorker`, and only the Python, TypeScript, and Go SDKs include it. Ours connects at startup to the same server we declared tools from and holds one MCP session for its whole life.

**Dana:** And how did the tools get declared?

**Lee:** A Python script opens `streamable_http_client(MCP_SERVER_URL)` and `ClientSession(read, write)`, awaits `mcp_session.initialize()` and `mcp_session.list_tools()`, then calls `client.beta.agents.create(...)` with a name, a model, and a `tools` list containing the `agent_toolset_20260401` entry plus one `custom` entry per MCP tool.

**Dana:** I'll try it on the worker machine.

**Lee:** Don't. It authenticates with `ANTHROPIC_API_KEY`, our Claude API key, so it runs where we create agents.